How big is the job? A parking-garage operator asks a contractor to estimate moving its occupancy reports off the old Python-only sandbox that Claude uses for the arithmetic.

The estimate has two parts. The old sandbox is the legacy version of Claude's code execution tool, and the request change is a single line:

```diff
- "type": "code_execution_20250522"
+ "type": "code_execution_20250825"
```

The current version requires no beta header, and existing Python code execution continues to work as it did.

The second part applies because the operator's software pulls numbers out of responses in code. After the change, the Claude API stops sending the earlier blocks for Python execution (`code_execution_result`) and sends new types for Bash and file operations: `bash_code_execution_result` and `text_editor_code_execution_*_result`. The contractor bills a moment for the edit and the remaining time for reviewing that response handling.